Subskill 1, "Intake & Assessment", is defined in `references/01-intake-assessment.md` of the Prior Authorization Review Skill in anthropics/healthcare. As one consolidated subskill, it collects request details, validates provider credentials and medical codes, searches for applicable coverage policies, extracts clinical data and maps it to policy criteria, assesses medical necessity, and generates a recommendation listed as APPROVE/DENY/PEND. The skill's README narrows that list: in default mode the AI recommends only APPROVE or PEND and never DENY, with the decision logic configurable in `rubric.md`.